**I set `deploymentMode` to `3p`, yet Claude Desktop still opens Claude.ai sign-in. I thought that value blocked it outright?**

It blocks Claude.ai sign-in only when the configuration names a connection. The value `3p` (third-party) keeps Claude Desktop on the connection that the configuration names, with no Claude.ai sign-in. When no connection is named, Claude.ai sign-in opens, so naming one is required for the block.

A typo in the value is not the cause, since a misspelled `deploymentMode` value counts as `3p`. Check two other conditions: the key is read from Claude Desktop 4.16336.0 onward, and it must be in an MDM profile or the local configuration file, because a bootstrap server's value is ignored.